**Code review: an AD FS `inferenceIdpOidc` block for Claude Desktop on 3P**

The change under review configures the OpenID Connect identity provider for Claude Desktop on 3P (version 2.7032.0 or later). The gateway validates tokens as an OAuth resource server.

```json
{
  "inferenceIdpOidc": {
    "clientId": "<client-id>",
    "issuer": "https://adfs.example.com/adfs",
    "resource": "claude-gateway",
    "appendOfflineAccess": false
  }
}
```

**Token type.** `bearerTokenType` is missing, so the default `id_token` applies, and that token's audience (`aud`) is `clientId`. A gateway acting as a resource server calls for `access_token`, whose audience must be the gateway itself. The `resource` attribute, which names the access-token audience, is also meant only for `access_token` mode.

**The `resource` value.** For AD FS it must be one of the relying-party trust's identifiers. A value without a scheme is sent as `https://<value>`, so this one would go out as `https://claude-gateway`. Plain names and GUIDs do not match for that reason. Please add an `https://…` or `urn:…` identifier to the trust and enter it here. Also confirm that the provider supports RFC 8707, which is a condition for using `resource`. An Entra ID setup would leave the attribute unset and let the scopes decide the audience, with something like `api://<server-app-id>/.default`.

**`appendOfflineAccess`.** Its default is true, which adds `offline_access` to the scopes in access-token mode so that the provider returns a refresh token for silent refresh. False is justified only when the authorization server rejects `offline_access` as an unknown scope, and the server's own refresh-token scope must then go into `scopes`. Nothing in this change shows a rejection, so remove the line.

```json
{
  "inferenceIdpOidc": {
    "clientId": "<client-id>",
    "issuer": "https://adfs.example.com/adfs",
    "bearerTokenType": "access_token",
    "resource": "urn:example:claude-gateway"
  }
}
```

Tell users before rollout that a changed `resource` means they must sign in again.